**I'm helping a student with a Windows PC set up the Claude API CLI. What route should we take, and is there a trap I should warn her about?**

She can install the `ant` CLI inside Windows Subsystem for Linux (WSL), using the same curl install script that macOS and Linux users run. From a WSL shell:

```bash
curl -fsSL https://platform.claude.com/install/ant.sh | sh
ant --version
```

The trap concerns where her code runs. If she signs in with the CLI inside WSL, for example with `ant auth login`, her application code should run inside WSL too, so that it can find that sign-in. Have her keep the CLI, the login and her programs together in the WSL environment.